**The install name of a Docker Compose MCP tunnel**

The install name matters when a Linux host already runs a tunnel stack. The reference steps for a Claude Enterprise MCP tunnel create a directory called `mcp-tunnel`:

```bash
mkdir -p mcp-tunnel/config && cd mcp-tunnel
```

If a stack on that host already runs from a directory named `mcp-tunnel`, using the same name replaces that stack's containers and can overwrite its files. Pick another install name in that case.